Automatic OAuth is the first method described in the plugin-dev toolkit's mcp-integration authentication reference. According to that document, Claude Code handles the complete OAuth 2.0 flow for SSE and HTTP Model Context Protocol (MCP) servers in six steps. A user attempts to use an MCP tool, Claude Code detects that authentication is needed, and it opens a browser for OAuth consent. The user authorizes in the browser, Claude Code stores the tokens securely, and it refreshes them automatically.